**Our developers already send Claude Code telemetry to a collector we run. We're rolling out the Claude apps gateway next week. Will that data just keep flowing?**

Only if you register that collector with the gateway. Once developers sign in, Claude Code sends its telemetry to the Claude apps gateway, which relays it to the destinations listed under `telemetry.forward_to` in `gateway.yaml`. When a signal has no destination there, the gateway accepts it and discards it.

Add your existing collector as a `forward_to` entry so it keeps receiving their data after sign-in. Destinations get metrics only by default, so enable the other signals if developers export them:

```yaml
telemetry:
  forward_to:
    - url: https://otel-collector.internal.example.com
      metrics: true
      logs: true
```

Logs and traces can include full Bash commands, tool inputs, and file paths, so check the collector's access controls first.